**I'm writing validation for our agent configs. What's the shape of an item in the `skills` array for Claude Managed Agents?**

Each item has `type`, `skill_id` and an optional `version`. The meaning of `skill_id` depends on `type`. For `"anthropic"`, the pre-built document skills, it is a skill name such as `"xlsx"`, `"docx"`, `"pptx"` or `"pdf"`. For `"custom"`, a skill your organization created, it is the ID from the Skills API, such as `"skill_abc123"`.

```json
[
  {"type": "anthropic", "skill_id": "pptx"},
  {"type": "custom", "skill_id": "skill_abc123", "version": "latest"}
]
```

On either type, `version` takes `"latest"` or a specific version number and defaults to `"latest"`. The array is passed to `client.beta.agents.create()` in the Managed Agents beta.